Grace and lapsed items, marked 🔴 in the ip-legal portfolio skill's deadline report, are posted immediately when they appear, whatever the schedule says. The ordinary Mode 2 deadline report follows a schedule that defaults to weekly and goes to whichever channel is named under Renewal alerts in CLAUDE.md. The component that runs the portfolio skill and does this posting is the `ip-renewal-watcher` agent, included in the ip-legal plugin of Anthropic's claude-for-legal repository.